`bash_code_execution_result` and `text_editor_code_execution_*_result` are the response types that current versions of Claude's code execution tool (`code_execution_20250825` or later) use for Bash commands and file operations in the sandbox. They take over from `code_execution_result`, the type that the legacy Python-only `code_execution_20250522` returned and that the Claude API no longer sends after an upgrade. Programmatic parsers need a review for that reason. A Bash result has this shape:

```json
{"type": "bash_code_execution_result", "stdout": "   A  B  C\n0  1  2  3\n1  4  5  6", "stderr": "", "return_code": 0, "content": []}
```